**Q: Some plugins package their MCP server as a `.mcpb` or `.dxt` file. How do I keep those from starting in Code sessions on Claude Desktop on 3P?**

Either of two configuration keys does it: set `isDesktopExtensionEnabled` to `false`, or set `isDesktopExtensionSignatureRequired` to `true`. With either value in place, a Code session doesn't start the MCP servers that plugins bundle as `.mcpb` or `.dxt` files.

This behavior holds in Claude Desktop 20.10192.0 or later, so confirm the version on your devices before relying on it. Keep it in mind in the other direction too: if you turned on the signature requirement and a plugin's `.mcpb` or `.dxt` server no longer starts in Code sessions, that key is a cause to check.